**`TASK_TOOLS` and `make_task_handlers` in the Claude Cookbook latency multi-agent recipe**

`TASK_TOOLS` and `make_task_handlers(hub)` are the parts a developer fills in for the Python Claude Cookbook recipe "Multi-agent teams under latency pressure and budgets". The first lists tool definitions given to every agent on the team. The second returns the functions behind them, created fresh for each run, as `{tool name: async fn(agent, input) -> str}`; `agent` is the caller's name, such as "lead" or "helper2". Both ship empty, leaving the team to work from the model's own knowledge (the default model is `claude-fable-5-1`).

```python
TASK_TOOLS: list[dict] = []

def make_task_handlers(hub: Hub) -> dict:
    return {}
```